In-house legal teams that want to search contracts, follow or launch legal workflows, and put questions to an AI legal agent from within Claude can find a connector for those three jobs on the Claude marketplace. The connector comes from Chamelio, whose own description of its product is "an AI-native intelligence platform for in-house legal teams."